**Your Anthropic account team and self-hosted Managed Agents**

Your Anthropic account team handles requests for access to self-hosted Claude Managed Agents, in which you run the server and it sends model calls to the Claude API, a cloud provider, or your own model gateway. If one of your Claude Console organizations has access already, sign in to the Claude Console at `https://platform.claude.com` and switch to that organization.